**When a desktop task needs a terminal**

Some tasks can't be done without a terminal, a run dialog or a launcher. In that case two precautions apply: ask a person before clicks and keyboard input, and confine the desktop so a command can't reach beyond the task's needs. For all other tasks, remove those programs. The reason lies in the Claude SDK computer toolset (beta, Python and TypeScript): a click can launch a program, and once such a window has focus, Claude's keystrokes are executed through `type`, `key` and `hold_key`.